Two steps of a music label's metadata clean-up job are both called "Verify", and the developer's progress table merges them into one row. The table also prints "Succeeded" when a step closes, even for jobs that later fail.

Both bugs concern phases, the declared stages of a workflow run in dynamic workflows for Claude Managed Agents (beta, `managed-agents-2026-04-01`). Each entry of `phases` on `workflow_run.created` has an `id`, a `name` and a `description`, and names aren't guaranteed unique. Rows should be keyed by `id`, as in this Python line:

```python
rows = {phase["id"]: phase["name"] for phase in phases}
```

As for the label, `workflow_run.phase_started` and `workflow_run.phase_ended` tell a client which phase is open. They say nothing about whether the phase's work finished, so "Closed" is the accurate word. How the run turned out is reported by `result` on `workflow_run.status_ended`.